**My manager wants a one-glance breakdown of what Agent Skills cost in context. Is there a single number I can give her?**

There are three numbers, one for each level at which Claude loads a Skill:

- **Level 1, metadata:** the `name` and `description` from the YAML frontmatter. About 100 tokens per Skill, always loaded at startup.
- **Level 2, instructions:** the body of `SKILL.md`. Under 5k tokens, loaded once the Skill is triggered.
- **Level 3+, resources:** bundled files such as references and scripts. No tokens until accessed.

So an installed but idle Skill costs roughly 100 tokens, a triggered one adds its instructions, and anything beyond that depends on which files the task touches. Reference files count when Claude reads them, while scripts add only their output.